Reconciling spend for a museum's exhibition-research agent, a developer sums the Claude API usage of each long session and assumes that the mid-session condensing step costs nothing. That step is compaction, the server-side summarize-and-continue edit, and its summarization call is billed like any other request. The call shows up under `usage.iterations`, so the developer's cost tracking needs to read that field before judging whether compaction lowered the session's total. There is also a choice of form. Compaction can run at a token threshold or on demand, and where a platform offers on-demand compaction, the docs prefer it to the threshold form. Its status and the platforms that offer it are listed on the Compaction page of the Claude Platform docs, which the developer should check before switching.